Suppose a coordinating agent in Claude Managed Agents (beta) needs helpers as capable as itself: identical model, identical system prompt, identical tool set. It can pass them standalone pieces of a task and merge their findings. Those helpers cannot pass work on to further subagents, so delegation to them stops at one level. The configuration that produces such helpers is the roster entry `{"type": "self"}`, placed in the list of delegates in the agent's `multiagent` block.